**I already have an Admin API key for my organization. That should be enough to manage federation issuers and rules in the Claude API, right?**

No. Admin API keys are not accepted on any of the Claude API's Federation endpoints, which manage workload identity federation (WIF). That applies to the federation issuer endpoints, the federation rule endpoints, and the endpoints for the workspaces attached to a rule. Each of them requires an OAuth access token carrying the `org:admin` scope. Read-only calls are no exception: even `GET /v1/organizations/federation_issuers` and `GET /v1/organizations/federation_rules` need the `org:admin` OAuth token instead of an Admin API key.